Managed Agents gained two capabilities in version 1.72.0 of the Anthropic Go SDK, released on 2026-09-10. The first was auto mode tool permissions for Managed Agents. The second was support for mounting public GitHub repositories in Managed Agents sessions without an `authorization_token`. That second addition was stated for public repositories specifically.